# Design note: how Claude Code compacts after `Prompt is too long`

Claude Code's automatic compaction responds to a request that exceeds the model's context window by replacing part of the conversation with a summary. What gets summarized depends on the shape of the conversation.

**Normal path.** The oldest exchanges are summarized and the newest are kept.

**Last resort.** Sometimes no whole exchange can be summarized. Claude Code then preserves your newest prompt word for word and summarizes everything ahead of it. If the conversation does not end with your prompt, it summarizes the entire conversation. Versions before v2.1.269 had no such fallback: compaction failed in this state, and the session met the same error on each following turn.

**When the last resort is skipped.** Claude Code does not attempt this recovery if the content it would carry forward contains no model reply and has less than about 1,000 tokens of your own text. A brief retry typed after an oversized paste is the typical case. `/clear`, which starts fresh, is the way out.

**When compaction itself fails.** An unavailable model, an authentication failure or another underlying error can stop automatic compaction. The cause is then appended to the message:

```text
Prompt is too long · automatic compaction failed: <the underlying error>
```

Running `/compact` by hand does not get around this, because it fails on the same error until that error is resolved. Fix the named cause first. Users on versions before v2.1.229 saw a bare `Prompt is too long` here, with no cause given.